Amara administers the authorization server behind her university's Model Context Protocol (MCP) tools. A developer asks her to make tokens last a very long time so that nobody has to think about renewal. She worries about how much damage one leaked token could then do.

The MCP authorization specification, version 2026-07-28, addresses this with two rules for authorization servers, and they differ in strength. Issuing short-lived access tokens is a SHOULD, a recommendation meant to reduce the impact of leaked tokens. Refresh token rotation is a MUST for public clients: when the client is a public one, the authorization server has to rotate its refresh tokens as described in OAuth 2.1 Section 4.3.1, "Token Endpoint Extension".

Amara declines the long lifetime, keeps access tokens short-lived, and turns on refresh token rotation for every public client that connects.